**How do I get a list of groups through the Claude API's compliance endpoints?**

*Which URL do I hit? I just need the groups.*

Call the List Compliance Groups endpoint, which is `GET /v1/compliance/groups`. The full URL is `https://api.anthropic.com/v1/compliance/groups`, and the response contains a list of groups:

```bash
curl https://api.anthropic.com/v1/compliance/groups \
    -H 'anthropic-version: 2026-10-21' \
    -H "Authorization: Bearer $ANTHROPIC_COMPLIANCE_API_KEY"
```

The groups arrive in the response's `data` array, one object per group, with fields such as `id`, `name` and `description`. Results are paginated, so check the `has_more` boolean as well. It tells you whether more groups exist beyond the ones that came back in that response.